# Upgrade note: shared project messaging rules in Claude Code v2.1.361

Two Claude Code settings limit messaging between sessions. `crossSessionInbound` decides whether incoming messages are delivered (`accept`), held with a notice (`hold`), or discarded (`refuse`). `isolatePeerMachines` set to `true` requires approval before Claude's `SendMessage` reaches one of your sessions on another machine. Take a repository that commits both to `.claude/settings.json`:

```json
{
  "crossSessionInbound": "hold",
  "isolatePeerMachines": true
}
```

## Before v2.1.361

The shared file could not be relaxed. No other source could override its `hold` or `refuse` to let more messages through, and its `isolatePeerMachines: true` applied over every `false`.

## From v2.1.361

Three sources can displace the shared file's value:

* the `--settings` flag
* a `.claude/settings.local.json` that git doesn't track
* managed settings, excluding the Windows HKCU registry, which users can write to

The trigger differs by key. For `crossSessionInbound`, the shared file's stricter value stops applying as soon as one of the three sets the key. When the untracked local file sets `accept`, Claude Code disregards the key in both project files. For `isolatePeerMachines`, the shared `true` stops applying only when one of the three sets `false`.

## Where a `true` still holds

`isolatePeerMachines` is accepted in any settings file. A `true` placed in user settings, `.claude/settings.local.json`, `--settings`, or managed settings beats any `false`, so a developer who always wants the approval prompt can put it in `~/.claude/settings.json`.